Suppose most of a task's wait in a Claude API application comes from tool execution outside the model, and the developer proposes caching the prompt. Caching affects the time to first token, so it leaves the largest part of that wait alone, and changes aimed at time outside the model matter more. Matching an idea to where the time is spent determines whether it can help. `/claude-api latency-optimize` applies this test and points to other levers when the proposed one misses the main delay.